**I assumed Claude Desktop could do everything the Claude Code CLI does. Where do I set non-interactive output for a script, or restrict tools for just one session?**

Neither option exists in the Code tab. The CLI flags `--print` and `--output-format` have no counterpart because Claude Desktop is interactive only. Use the CLI when you need scripting or automation. It can run on the same machine and project while Desktop is open.

The flags `--allowedTools` and `--disallowedTools` have no per-session equivalent in Desktop either. You can still control tools through configuration, because permission rules in your settings files continue to apply to Desktop sessions.